While building a mobile checkout, Priya remembers that she solved retry handling months ago in a different project. She would like the answer without digging through old threads.

In Claude Code Projects, which is in public beta, Claude can read another of her projects on Pro, Max, and Ultra plans. In the project conversation she names the project and says what she needs:

```text
Check my Payments API project for how it handles retries
```

Claude then asks for access. Selecting **Always allow** reaches further than this one request: it turns on the Payments API project's **Let Claude access this project from elsewhere** setting. From that point Claude in all of her other projects, not only the mobile one, can access Payments API until she turns the setting off. She can do that in the Payments API project under **Project settings > General**.